**Repeat runs and failure text in email-agent actions**

Two questions matter when writing the function behind an action button in the Claude Agent SDK's email-agent demo (anthropics/claude-agent-sdk-demos): what a repeated run does, and what a failure says. Ideally a second run with the same parameters changes nothing further, and a failure explains itself in clear terms that someone can act on. The demo's Actions Specification (v2) asks for both in action handlers. The first property is idempotency, advised "when possible" and not as an absolute rule, and the second is clear, actionable error messages.